**Finding out why a plugin version didn't pass the security scan**

A developer who has submitted a plugin to the Claude plugin directory and wants to see how the security scan judged a version should look for one of two kinds of text. The first is the general label **Didn’t pass the security scan**. The second names the category of what the scan found, for example **Sends data to an undisclosed destination**. To see either one, open the developer portal at claude.ai/directory/manage, go to the plugin's page, and open the **Versions** tab.